Setting up a new digital sales room or onboarding space in Valuecase from a Claude conversation, adding pages and blocks, bringing in a stakeholder and later archiving the space are each matched by a named tool. In that order, the tools are `create_space`, `create_page`, `create_block`, `add_space_stakeholder` and `archive_space`. All five appear in the tool list of the Valuecase App on the Claude marketplace.